Every risk detection alert in self-hosted Claude Managed Agents goes to the same list of addresses, and each recipient sees the others. An entry is a plain address like `alerts@example.com`, without a display name. No default list exists, so email setup requires you to fill one in. The setting for it is `mail.recipients`, and the matching environment variable is `CMA_MAIL__RECIPIENTS`.